**Q: I'm new to all this and a bit nervous about letting AI agents do things on my site. Does WebMCP Evaluator say anything about what they shouldn't be allowed to touch?**

It does. WebMCP Evaluator, a Claude marketplace plugin that reviews one public HTTPS page and writes a build plan for making it ready for AI agents, devotes one of the plan's three parts to this question. That part is the "Do-not-expose list," and it names actions that agents must not be given. The plugin's listing offers payment, ordering, or anything irreversible as examples of such actions. The other two parts of the plan, registered tools and recommended tools, deal with the tools a page already has and the ones to add.